**Q: I've been matching slides to the themes in Anthropic's theme-factory skill, and I remember Forest Canopy using FreeSans for everything, headings included. Is that right?**

Only the body text is FreeSans. The Forest Canopy theme in the anthropics/skills repository specifies two different fonts: headers are set in FreeSerif Bold, and body text is set in FreeSans. The typography entry in `skills/theme-factory/themes/forest-canopy.md` reads:

```markdown
## Typography

- **Headers**: FreeSerif Bold
- **Body Text**: FreeSans
```

To match the theme, change your slide headings to FreeSerif Bold and leave the running text beneath them in FreeSans.